At a regional bakery chain, the communications coordinator looks after a handful of social accounts. She would like Claude's help with all of them but dreads the idea of repeating a setup for every account, one network at a time.

Her accounts already sit together in a workspace in Typefully, a scheduler for X (Twitter), LinkedIn, Substack, Threads, Bluesky, and Mastodon. The Typefully listing on Claude's marketplace says a single connection is enough: "Connect once and Claude can manage every social media account in your Typefully workspace." The scope is the workspace, so the accounts Claude can manage are the ones inside it. She makes the connection through the "Add to Claude" option at claude.com/marketplace/plugins/typefully, and from then on she can ask Claude to work on any of those accounts.